**Q: Which Claude Marketplace plugins do teams usually start with?**

The Claude Marketplace has a "Most popular" list, described as "The plugins teams reach for first." It names ten plugins: Google Drive, Gmail, Google Calendar, Microsoft 365, Canva, Slack, Notion, Atlassian, Figma and Supabase. A plugin connects a team's apps, data and tools to Claude, so these ten cover work such as searching files, drafting email replies, managing a schedule, exporting designs and managing databases. The marketplace keeps a separate list, "Trending now," for plugins that are growing fast in a given week.